**Failures that happen before the model is called**

Certain rejections on a Claude message thread (beta) come early enough that the model never starts, so token use is zero and the stored thread keeps its state and its expiry time. One of them is a 404 whose `error.type` is `not_found_error`; its code is `thread_not_found`. The remaining four are 400s typed `invalid_request_error`, with the codes `thread_unsupported_request`, `thread_continue_in_flight`, `thread_already_continued`, and `thread_fingerprint_mismatch`.